**next_page in List Code Artifacts**

`next_page` is the pagination token returned by List Code Artifacts (`GET /v1/compliance/apps/code/artifacts`) in Anthropic's Compliance API. The sample response ends with a token and `has_more` set to true:

```json
"has_more": true,
"next_page": "cGFnZV90b2tlbl9leGFtcGxlXzE3MzQ1Njc4OTA="
```

The client sends this value as the `page` query parameter of its next request. The token is opaque and its format may change without notice, so it must not be parsed or interpreted. Requests continue until `next_page` is absent, even if some pages along the way are short or empty.